Claude Viewer, Claude User and Claude Admin are the display names of the predefined IAM roles that bundle the permissions of Claude Models on Google Cloud (Anthropic managed). Their identifiers are:

- Claude Viewer: `roles/claude.viewer`
- Claude User: `roles/claude.user`
- Claude Admin: `roles/claude.admin`

The roles nest in that order. Claude User contains everything in Claude Viewer, and Claude Admin contains everything in Claude User.